Computer use entered the Claude API on October 22, 2024, in the form of tools defined by Anthropic. These tools were intended for the new Claude Sonnet 3.5, meaning the upgraded version of that model which became available on the Claude API the very same day. The tools and the model upgrade therefore share a release date.